If an engineer asks to vary a parameter that does not drive a CAD model's geometry, the resulting variants would silently ignore the request. To prevent that, Claude is directed to begin by reading the model's parameter set, reporting which parameters are driving dimensions, and stopping with an explanation when a requested one is not. This first check belongs to the design-space-explore skill of Claude for Manufacturing and is detailed in `reference/parametric-check.md`.